**New here. What are MCP Core Maintainers responsible for? Is it mostly reviewing code?**

Their duties span the whole Model Context Protocol (MCP) project rather than one area's code. Core Maintainers steward the design principles and the roadmap, and they are expected to hold to long-term restraint in how the protocol evolves. When a technical question is contested or cuts across areas, or a governance matter comes up, they decide it under the project's decision process.

They also represent MCP externally, plan succession and watch community health. The meeting commitment is a Core Maintainer meeting every two weeks plus Steering Group meetups. The operational health of a single area, such as an SDK or a tool, is a Maintainer's duty.